`claude_plugin_listed_web_request_sites_accepted` is recorded in the Claude Compliance API feed when an admin accepts, for the organization, the new sites in a plugin version. The effect of the acceptance is that Claude can reach those sites. The type can be requested from `GET /v1/compliance/activities` through the `activity_types[]` filter:

```
GET /v1/compliance/activities?activity_types[]=claude_plugin_listed_web_request_sites_accepted
```